A food-truck ordering app earns pennies per order, so its developer is hunting for cheaper models to answer menu questions without giving up room for long chat histories. The two lower-priced options in the current Claude lineup are Claude Sonnet 5.6 and Claude Haiku 5.5.

| | Claude Sonnet 5.6 | Claude Haiku 5.5 |
| :-- | :-- | :-- |
| Input / output per million tokens | $2 / $10 | From $0.10 / $0.50 |
| Thinking | Adaptive (always on) | Adaptive |
| Reliable knowledge cutoff | October 2026 | June 2026 |

Neither gives up capacity. Each has a 1M-token context window, a 128K-token max output on the synchronous Messages API, and default effort `medium` on the Claude API. Adaptive thinking lets the model decide how much to think, steered by effort.

The Claude Haiku 5.5 figures are "from" prices, so the developer should treat them as a starting point and consult the full price list.